The Qualia Connect plugin for Claude, which links an assistant to a user's Qualia Connect account for work with a title company, provides eleven tools. Its Claude marketplace listing names them in alphabetical order:

- `ask_document_question`
- `draft_message`
- `get_current_user`
- `get_document`
- `get_order_details`
- `list_orders`
- `list_title_companies`
- `missing_functionality`
- `place_order`
- `send_message`
- `show_order_progress`